**How many mock tools to convert at a time**

With 19 tools running on static JSON, it can be tempting to connect all of them to live services in a single rewrite. The better order is one at a time: convert a single tool, `search_knowledge_base` for example, and confirm that it works against the real API before touching the next. The Claude Agent SDK workshop (`anthropics/agent-sdk-workshop`, Python) sums up this incremental path as starting narrow.